**Bare `"Edit"`, `"Write"` and `"NotebookEdit"` rules**

A bare `"Edit"`, `"Write"` or `"NotebookEdit"` entry shouldn't appear in a repository-committed `permissions.allow` used by a Claude Code self-hosted environment. A bare file-tool rule matches the tool regardless of path, granting writes anywhere on the host rather than only in the workspace. The runner's write-scope confine guard flags such a session. With `--confine-repo-settings enforce`, the runner refuses to spawn it instead of logging and continuing. Self-hosted environments are in public beta on Team and Enterprise plans.